The maintainer of a Go SDK for the Model Context Protocol (MCP) is writing her release checklist. She has a step for the moment a protocol feature is flagged as outgoing, and she has left an empty heading for whatever is owed on the day it disappears from the specification.

That heading can stay empty. SEP-2596, MCP's feature lifecycle policy (created 2026-04-17), says removal imposes no additional requirements on SDK maintainers. SDKs implement deprecation as part of the SDK Tiering System, defined in SEP-1730.

The obligations come earlier and apply to Tier 1 SDKs. Once the revision that marks a feature Deprecated is released as Current, a Tier 1 SDK MUST mark the matching API surface with the language's native mechanism in its next release, such as Go's `Deprecated:` doc convention. It SHOULD also emit a runtime warning when the feature is exercised.